Name collisions between plugin skills and organization skills block certain uploads in the Claude Enterprise Plugins API. The check concerns a plugin that belongs to the library marketplace: when its new version introduces a skill whose name an organization skill already has, the version is rejected. You can clear the clash from either side, by renaming the skill inside the upload or by removing the organization skill in claude.ai. The rejection arrives as `409 skill_name_taken`.